Grace, an analytics engineer, has spent months describing her company's tables in dbt, yet the Claude-based tool that turns questions into SQL sees only bare column names. For teams that manage data with tools like dbt, the Claude Cookbook guide "Text to SQL with Claude" (September 23, 2024) suggests including relevant data catalog details in the prompt, in addition to the schema:

- table overviews from dbt `.yml` files
- column explanations, including calculations or business rules
- table relationships and data lineage
- data quality checks and expectations
- update frequency, for time-sensitive queries

More information about structure and content can help Claude generate better queries. For a question about yesterday's revenue, Grace would add the revenue table's overview, the explanation of how the revenue column is calculated, and how often that table is updated.